A three-person accounting firm is launching its first agent, and the partner handling setup asks what, at minimum, it should write down. In Anthropic's Zero Trust guide for AI agents, the Foundation tier of action logging, the minimum viable level for smaller or initial deployments, calls for comprehensive logs of agent actions with timestamps and context. All tool invocations, data access and external communications are logged. Each entry includes the agent's identity, the details of the action and the request context. Logs are retained according to regulatory requirements. The guide's purpose for this record is to capture what agents do, when, and under what authority, which forms the foundation for incident investigation, compliance demonstration and behavioral analysis.